# Questions about IP addresses and ports in Claude Code's sandbox domain lists

**Can the sandbox allowlist hold IP addresses?**
Yes. Each string in Claude Code's `sandbox.network.allowedDomains`, the setting that pre-allows destinations for sandboxed commands, may be a domain, a wildcard pattern, or an IP literal.

**How is an IPv6 address written?**
It goes in square brackets, and a port may follow the closing bracket. This allows port 443 on the IPv6 address `::1`:

```json
{
  "sandbox": {
    "network": {
      "allowedDomains": ["[::1]:443"]
    }
  }
}
```

Writing `"[::1]"` instead allows every port on that address.

**What does leaving out the port do?**
The entry then matches all ports. For a portless IP address or `localhost`, that means every service on the host, so use the `:port` suffix when a command needs just one port.

**Does the block list use different notation?**
No. `sandbox.network.deniedDomains` takes an array of strings in the same wildcard, port, and bracketed IPv6 syntax. If a destination matches an entry there, it remains blocked even when `allowedDomains` matches it too.

**What should I do when Claude Code questions how an entry is spelled?**
The `claude doctor` command may report `Sandbox network domain entries have unreliable spellings`. The report comes with a printed fix, which you apply to the entries.